**I use a screen reader, and the boxes and animations in Claude Code make it hard to follow. Is there a plainer mode, and does it cover background sessions?**

There is. On Claude Code v2.1.181 or later, start with:

```bash
claude --ax-screen-reader
```

Output is then rendered as flat text, with no decorative borders or animations. The flag forces the classic renderer, which means the `tui` setting has no effect while it is on. It also takes precedence over `CLAUDE_AX_SCREEN_READER` and over the `axScreenReader` setting, if you have either one configured.

Background sessions are the exception. When you attach to a background session, it still renders fullscreen.